A mobile-app team has a code-review agent and a test-writing agent, and a cron script passes work between them. They want one lead agent to decide who does what.

In Claude Managed Agents (beta), they list both under `subagents.predefined_agents` when creating the lead. With the Python SDK, where `reviewer_agent` and `test_writer_agent` were created earlier:

```python
lead_agent = client.beta.agents.create(
    name="Engineering Lead",
    model="claude-opus-5-6",
    system="Delegate code review to the reviewer agent and test writing to the test agent.",
    tools=[{"type": "agent_toolset_20260401"}],
    multiagent={
        "type": "multiagent_20261001",
        "subagents": {
            "type": "enabled",
            "predefined_agents": [
                {"type": "agent", "id": reviewer_agent.id},
                {"type": "agent", "id": test_writer_agent.id},
            ],
        },
    },
)
```

Two defaults stay on unless turned off. The lead can still delegate to inline agents, which are unsaved agents it defines itself. It can also use dynamic workflows, programs that run many agents in the background. The `multiagent_20261001` type is not available on Amazon Bedrock.